Allis Yao, co-founder of the code review platform cubic, explained why stated confidence matters to her company, which chose Claude Sonnet 4. "Different teams have different tolerances for what they like or what they don't," she said in Anthropic's case study on cubic. For that reason, she called it really important to have a model that can say "I'm very confident in this but less confident in that".